**`maxTokens` in an MCP sampling request**

`maxTokens` sets the maximum number of tokens to generate in a Model Context Protocol (MCP) sampling request, which a server uses to obtain an LLM completion through the client. The parameter is required, and the client MUST respect it. That sets it apart from `temperature`, `stopSequences` and `metadata`, which the client MAY modify or ignore. Sampling is deprecated as of protocol version `2026-07-28`, and new implementations SHOULD NOT adopt it.